**Ruby: an ignored token becomes an `ArgumentError`**

Ruby code that supplied both a key and a token used to run, sending the key and ignoring the token; only `credentials:` combined with `config:` was rejected. The Claude API Ruby SDK for API version `2026-10-21` rejects any two non-`nil` credentials, with a message such as "Pass at most one of `api_key:`, `auth_token:`, `credentials:`, or `config:`. Received `api_key:`, `auth_token:`." Supply just the one you want sent, and neither environment credentials nor disk profiles serve as a fallback. This applies to `Anthropic::Client.new`, while the platform clients follow their own rules.

```ruby
Anthropic::Client.new(api_key: api_key)
```